**One definition, two calls**

While tidying a TypeScript migration tool, Oluwaseun notices that the description of his custom helper is handed to the Claude Agent SDK twice: once when the helper first runs and once for the follow-up question. It looks redundant, and he is about to delete the second one.

It should stay. The helper is a custom subagent, a separate agent instance defined through the `agents` parameter. When resuming a custom subagent, pass the same agent definition in `agents` for both the first query and the resuming query. A shared constant keeps them identical:

```typescript
const agents = {
  "endpoint-finder": {
    description: "Locates and catalogs API endpoints in a codebase.",
    prompt: "You find and document API endpoints. Report each endpoint's path, method, and handler.",
    tools: ["Read", "Grep", "Glob"]
  }
};
```

The first call uses `options: { allowedTools: ["Read", "Grep", "Glob", "Agent"], agents }`. The second adds `resume: sessionId`, the session ID captured earlier.